# Who owns each prefix in a Case bucket

Enterprise Frontier Safeguards, a beta feature of Claude Platform, runs its review process through files. It is offered under your agreement with Anthropic, such as the Internal use only terms, the Commercial Terms of Service and the Service Specific Terms. The storage it writes to is your Case bucket, the one you pick under **Safety Case and Transcript storage**.

A Safety Case is Anthropic's request that your team investigate a set of messages. A Transcript is a readable copy of one such message, and a Safety Notice is a message that Anthropic can write about your cases. On Amazon S3 these files are laid out as follows:

| Prefix | Written by | Read by |
| --- | --- | --- |
| `review-cases/` | Anthropic, as `<id>.json` | Triage, reviewers |
| `review-notices/` | Anthropic, one file per notice it writes as a file | Triage, reviewers |
| `transcripts/flagged/` | Anthropic, only for messages it has a copy of | Reviewers |
| `review-responses/` | Your reviewers | Anthropic receives the response |

Your team's part ends with the response file. Closing the case is Anthropic's step.

Anthropic recommends that permissions follow these prefixes, so that people who triage alerts never see prompts and responses. Reading a prefix takes `s3:GetObject` on it, `kms:Decrypt` on the bucket's key, and `s3:ListBucket` on the bucket. Narrow that last permission with an `s3:prefix` condition, because other parts of `transcripts/` can contain requests that never lead to a Safety Case. A reviewer who writes responses needs two more: `s3:PutObject` on `review-responses/*` and `kms:GenerateDataKey` on the key.

Both prefixes that triage reads, `review-cases/` and `review-notices/`, should raise an alert on each new file, so that a response can start promptly.